The developer of a recipe-scaling kitchen app wants to tell Claude "your arguments were garbled, try again" whenever streamed tool input turns out to be broken JSON. Her plan is to send back a tool result flagged `is_error`, the marker for a failed tool call.

With the streaming tool runner in the Claude TypeScript SDK (`client.beta.messages.toolRunner` with `stream: true`), that reply is impossible for JSON that cannot be parsed at all. A tool result answers a `tool_use_id`, and here the `tool_use` block never completed, so no such ID exists. The `for await` loop rejects instead.

Her app should re-issue the turn. It catches the rejection, rethrows any `Anthropic.APIError`, caps consecutive failures, and creates a fresh runner:

```typescript
runner = client.beta.messages.toolRunner({ ...runner.params });
```

The failed turn was never appended to `runner.params`, so completed tool calls are not run again.